**Modeling pagination types in TypeScript for Claude Managed Agents**

A TypeScript client that calls the Claude Managed Agents API (beta) over HTTP needs types for the pagination fields. On most list endpoints the request side has three query parameters and the response side has up to two cursors, which are opaque values marking a position in the list. The interface names below are your own, and the field names are the API's.

```typescript
interface PageQuery {
  limit?: number;
  page?: string;
  order?: "asc" | "desc"; // only where sorting is supported
}

interface PageCursors {
  next_page: string | null;
  prev_page?: string | null;
  has_more?: boolean;
}
```

`prev_page` is both optional and nullable because it has three states. At present `GET /v1/sessions` is the only endpoint that pages backward. There the field holds a cursor, or `null` on the first page. Every other list leaves the key out of the JSON, so declaring it as required would describe a field that never arrives. A check such as `body.prev_page === null` also misreads those responses, since the missing key yields `undefined`.

Going back one page of sessions is a manual step. Take `prev_page` from the response and issue a fresh request with that value in `page`. The SDK's auto-pagination can't do it for you, because it travels only forward.

`has_more` is optional because just some `page`-scheme endpoints include it alongside `next_page`. Don't use it as a discriminant between response types. Claude API endpoints that page with `after_id`/`before_id` return a `has_more` boolean too, so its presence tells you nothing about the scheme. Confirm the exact fields on each endpoint's reference page before assigning it one of these types.